`/permissions` became available while Claude is working in Claude Code 2.1.234 (August 17, 2026), and rule changes made there applied to the rest of the current turn. The same release allowed `/add-dir <path>` during work. In the fullscreen TUI (terminal user interface), the dialogs for `/add-dir`, `/autocompact`, `/theme`, `/help`, `/config` and `/advisor` began opening mid-turn.